**Switching a deployment to a different tunnel ID**

Changing the value of `TUNNEL_ID` on a host that was already provisioned causes a new CA to be generated and registered for the MCP tunnel, and an empty `data/` directory has the same result. Only two certificates may be active in this Claude Platform research preview, so with both slots full, one must be revoked in the Claude Console first. When neither change has happened, repeating provisioning reuses the CA and tunnel ID saved in `data/` without making another tunnel. This is the idempotent behavior of `setup init`.